**Which computer tools make `confirm` a hard requirement? My driver only has `hold_key` and screenshots, so I assumed I was exempt.**

You aren't exempt: `hold_key` counts. In the beta computer toolset of the Claude Python and TypeScript SDKs, the driver (your class that operates the desktop) needs a `confirm` callable as soon as it implements any one of the three keyboard tools: `type`, `key`, or `hold_key`. `confirm` is the function that approves or refuses each call. Leave it out and the constructor raises a configuration error.

There are two ways forward. Pass a `confirm` when you construct the driver, or use `configs` to turn the keyboard tools off, which is the only exception to the requirement.